Converting an existing workspace isn't possible for every customer adopting the Enterprise Frontier Safeguards beta on Claude Platform on AWS. Some must build a fresh workspace, pick the EFS card as they create it, and leave their traffic on the older workspaces until they've completed the setup check. This applies to organizations with a Legacy Zero Data Retention (ZDR) arrangement, whose existing **Legacy ZDR** workspaces get an **Ineligible** badge on the card in the Claude Console.